When estimates run too low, cells that should have been cut from a Claude cost search appear cheaper than the current best passing cell and stay in play. One measured program saw its early estimates come in roughly 2× optimistic. The consequence is called under-pruning, and it is why the model × effort walk forbids projecting a cell's cost purely from priors and relies on measured token profiles multiplied by each tier's prices.